**A rate limit is cleared by waiting, and raising spend won't help**

During an outage, an on-call engineer and his teammates fire off messages to Claude in Slack in quick succession. One comes back with "That message didn't get through to Claude." He asks his manager to approve a higher budget.

More budget wouldn't change anything. In Claude Tag, the product that puts Claude in Slack, a reply that says "That message didn't get through to Claude." or begins "Rate-limited delivering that message" is a rate limit: requests arrived faster than Claude accepts them at that moment. It looks similar to a spending cap but is a different problem, and raising the spend limit doesn't clear it.

He should wait a few seconds, then send the message again. A spend limit reads differently, starting "You've reached a Claude Tag spend limit," and that one does need an admin to raise it.